After adopting Claude Opus 5.5, the maintainer of a construction-estimating agent wants a quick list of code locations that might rewrite earlier turns. Opus 5.5 uses preserved thinking, where the Claude API checks every replayed `thinking` block against the system prompt, tools and messages that came before it, and an edit invalidates the reasoning after it.

The preserved thinking migration's script can search the repository:

```text
python3 shared/preserved-thinking-migration/prefix_diff.py --scan path/to/repo
```

Its output is a set of `file:line` locations grouped by cause. Each one is only a regular-expression match, so it is a lead. To turn a lead into a reportable finding, the maintainer reads the code at that line and then confirms the edit, either with the pair diff (the same script comparing consecutive captured requests) or with the API's own response.